Fridays at a small studio making a gardening-calendar app are reserved for experiments. This week a developer wants to test fresh Claude capabilities and tell Anthropic how they work out. He has begun sketching hand-built HTTP calls, assuming the Python library covers only finished functionality.

He can drop the sketch. Beta features of the Claude API exist so that developers can try new functionality and give early feedback, and the Anthropic Python SDK makes most of them reachable through the client's `beta` property. The call becomes `client.beta.messages.create(...)`, with the chosen feature's beta header listed in `betas`. This example enables context editing:

```python
from anthropic import Anthropic

client = Anthropic()

response = client.beta.messages.create(
    model="claude-opus-5-6",
    max_tokens=1024,
    messages=[{"role": "user", "content": "When should I sow carrots?"}],
    betas=["context-management-2025-06-27"],
)
```

The `beta` property covers most beta API features, which is not a promise that it covers every one.